Authentication history, a Claude Console page at `https://platform.claude.com/keys/workload-identity?tab=history`, lists Workload Identity Federation exchange attempts and stores the deny reason on each attempt's entry. An entry marked `match_subject_prefix` means the JWT's `sub` claim failed the federation rule's `subject_prefix`. One marked `workspace_id_required` means the rule spans multiple workspaces and the request named none. These reasons are not included in the `401` response itself.